"What cannot be right does not compile" is a design principle in the `CLAUDE.md` of anthropic-sdk-rust, Anthropic's Rust SDK. Under it, a setter is on the struct of a variant and never on the enum, and a state that callers can see is a type or an enum, never a private flag. A companion rule forbids helpers for what Rust can already say. A variant of a union gets no `as_x()` or `is_x()`, because callers `match`, and `From`, `TryFrom` or `Into` come before a name of the SDK's own.